**Prompt cache reads on Claude Mythos models**

A prompt cache read is billed for tokens that a request reads from the prompt cache, and its price depends on the model. Claude Mythos 5.2 charges $0.20 USD per million cache-read tokens, while Claude Mythos 5.1 charges $0.25 USD per million. Both figures apply to the named model only, so neither should be used as a general cache-read rate across Claude models.